A build engineer is setting up automated checks for her company's copy of a shopping assistant. The build machine has no API key, and a teammate fears that someone will add a tool to the shared core and forget the Agent SDK version.

The test suite of `shopping_agent_sdk`, in Anthropic's `anthropics/commerce-agents` repository, covers both concerns:

```bash
pytest shopping-agent/runtime-agent-sdk/tests
```

It calls the registered tools in-process and needs no credentials, so it runs on her keyless machine. The suite also compares the registered tool surface, meaning the tools this package registers, with `shopping_agent.tools.registry`, the core's list of tool contracts. According to the package's README, this comparison means the package "cannot drift behind the core."